**I've added quite a few skills to my project, and I'm not sure Claude Code is listing all of them. Can I verify that from the TypeScript Agent SDK?**

You can, by comparing two numbers in the `getContextUsage()` response: `skills.totalSkills` and `skills.includedSkills`. Comparing them tells you whether every skill that was discovered made it into Claude Code's skill listing. Equal values mean all of them are in, while a lower `includedSkills` means some were left out.

```typescript
// q is the Query object that query() returned
const usage = await q.getContextUsage();
if (usage.skills && usage.skills.includedSkills < usage.skills.totalSkills) {
  console.log("Some discovered skills are not in the listing");
}
```

Because `skills` is an optional field, check that it exists before reading the counts.